Investigating a vulnerability calls for knowing who owns an asset, how risky the issue is and which remediation processes apply. One security platform assembles the needed context from a continuous intake of threat feeds, asset inventories, logs and scanners. An autonomous agent then follows ownership across systems, combines business context with threat intelligence into a risk score, and matches each asset to its remediation processes, while teams can ask plain-language questions and get explainable findings back. The claude.com case study describes this as the investigation stage of Cogent's platform, where Claude is the reasoning layer.